**Do I actually have to tell Claude that it's allowed not to know something? Seems like that should go without saying.**

Say it anyway, and say it explicitly. Giving Claude clear permission to admit uncertainty is one of the basic strategies for minimizing hallucinations, meaning text that is factually wrong or inconsistent with the context. This one technique can drastically reduce false information in Claude's output.

The permission takes a single sentence in the prompt. For a question about release history, it could read:

```text
Which version of our mobile app introduced offline mode? If you're unsure, say "I don't know."
```

An admitted gap is something your application or a reader can follow up on. The instruction lowers the amount of false information without bringing it to zero, so critical facts still need validating.